$0.10 per million tokens is the price Anthropic now charges for prompt cache reads, meaning tokens read back from the prompt cache, on one particular model. The earlier price was $0.20 per million tokens, so the new rate is half the old one. Because each model has its own cache read price, no single number holds across all of them. The model that received this reduction from $0.20 to $0.10 is Claude Sonnet 5.5.